Two requests reached a bioinformatician on the same morning. A platform group wants a reusable processing tool that other teams will install and run. A project lead wants a plot comparing two treatment groups for a meeting. Both jobs involve code, and she is unsure which Claude product suits each.

Anthropic's Claude Science product guide settles the choice by what the work produces: "Use Claude Code when the output is software that ships to other teams; reach for Claude Science when the output is an analysis, a figure, or a result." The processing tool is software for other teams, so it goes to Claude Code, Anthropic's command-line interface for software engineering teams. The plot is a figure, so it goes to Claude Science, the research application that tracks the provenance of every artifact.